**Q: Did many people try Claude Design when it came out, and what is Anthropic trying to do with it?**

Anthropic said that over one million people used Claude Design in its first week, and that user feedback is shaping what it builds next. The company's stated goal for Claude Design has two parts. The first is letting users explore more directions than a deadline usually allows. The second is making the handoff to polish or build as easy as possible. In the article "Claude Design now stays on brand for daily work," Anthropic said this goal remains the same as before and now serves a lot more people.